Swap "own product" for "accused product" in the output format of the `fto-triage` (freedom-to-operate) skill, and the result is the format Claude uses when triaging patent infringement. What gets delivered is a set of claim charts, flags on individual claim elements, flags on defenses, and a routing of the matter to patent counsel. This is the patent mode output of infringement-triage, which sits beside `fto-triage` in Anthropic's ip-legal plugin in the claude-for-legal repository.